**Steps to make the Claude apps gateway send IdP hostnames, not IPs, to my proxy?**

On v2.1.331 or later, there are four:

1. Set `oidc.use_proxy: true` in `gateway.yaml`.
2. Set `CLAUDE_GATEWAY_IDP_CONNECT_BY_HOSTNAME=1` in the gateway's environment.
3. Keep the hosts named in your identity provider's (IdP's) discovery document out of `NO_PROXY` and `no_proxy`.
4. Use `https` for every IdP URL that goes through the proxy. An `http://` URL fails with `ECONNREFUSED_SSRF`.

```yaml
oidc:
  use_proxy: true
```

```bash
export CLAUDE_GATEWAY_IDP_CONNECT_BY_HOSTNAME=1
```

Once that variable is set, the gateway no longer checks which address a proxied IdP hostname resolves to. That job moves to the proxy: allow the IdP's hosts there, and make it refuse any name that resolves to a loopback, unspecified (`0.0.0.0`), link-local, or cloud metadata address.